# Code review: `get_alerts` in a Rust MCP weather server

These comments review a draft of a Model Context Protocol (MCP) weather server written in Rust with the `rmcp` crate, measured against the MCP tutorial for revision 2026-07-28.

**1. Complete the declaration.** The draft's `#[tool]` attribute has a description but no output schema. In the tutorial's server, each tool states both in the attribute, receives its arguments through `Parameters<...>`, and returns `Result<CallToolResult, ErrorData>`:

```rust
#[tool(
    description = "Get weather alerts for a US state.",
    output_schema = schema_for_output::<Vec<Alert>>()
)]
async fn get_alerts(
    &self,
    Parameters(MCPAlertRequest { state }): Parameters<MCPAlertRequest>,
) -> Result<CallToolResult, ErrorData>
```

**2. Report upstream failures as tool failures.** When the HTTP helper `make_nws_request` cannot get data from the weather service, return `CallToolResult::error` inside `Ok`. The MCP client then receives a tool failure.

```rust
let Ok(data) = make_nws_request::<AlertsResponse>(&url).await else {
    return Ok(CallToolResult::error(vec![ContentBlock::text(format!(
        "Unable to fetch alerts for {state}."
    ))]));
};
```

**3. Zero alerts is a success.** The draft uses the error path when the list is empty. The tool should instead answer with the text "No active alerts for this state." and an empty array as structured content.

**4. Give absent fields a default.** An alert can lack fields, so fill them with `unwrap_or_else`:

```rust
severity: props.severity.unwrap_or_else(|| "Unknown".into()),
description: props
    .description
    .unwrap_or_else(|| "No description available".into()),
```

**5. Name the server.** The draft's `get_info` method leaves `server_info` unset in the `ServerConfig` that it returns, so the server identifies itself with the name and version of the `rmcp` crate. Add this line:

```rust
info.server_info = Implementation::new("weather", "1.0.0");
```